`Google Cloud refused this sign-in. Ask your admin to check the Workforce Identity settings.` is a Claude Code in-app sign-in message. It means the developer signed in at the organization's identity provider, but Google Cloud refused to exchange that provider's ID token for a Google Cloud token. On the Enterprise Admin Console **Connection** page, the admin checks **Workforce Identity audience** and **Workforce Identity billing project** against the workforce pool and its provider in Google Cloud. The provider in Google Cloud must also have the same client ID as **Client ID** in **Workforce Identity IdP (OIDC)**.